**Two things that "Model deprecations" records per model**

The page titled "Model deprecations" in the Claude Platform documentation covers every Claude model and gives two things for each: its lifecycle status and its retirement commitment. It is found at https://platform.claude.com/docs/en/about-claude/model-deprecations. Claude Mythos 5.1 shows what these values look like. Its status is Active (verification required), meaning access is limited to organizations verified through Anthropic's verification programs, and its retirement is committed to come not sooner than September 1, 2027.